Ticking **Allow MCP servers** looks like the quickest way to clear a warning, and the developer of a climbing gym's staff-handbook agent is about to do it. The recommended fix is different. The agent uses an MCP tunnel (research preview on Claude Platform) to reach a private MCP server, and the Claude Console warns below the **Environment** field that the chosen Claude Managed Agents environment blocks MCP servers.

Clicking **Edit environment** opens the environment in a new browser tab. Under **Networking**, the developer adds the host from the server card's **Resolves to** line, for example `wiki.abcd1234.tunnel.anthropic.com`, to **Allowed hosts**. The **Allow MCP servers** checkbox stays unchecked. After **Save**, the developer returns to the tab with the Create session dialog box. An environment that shows no warning when selected needs no editing.